**Stopping a user's model choice from carrying over**

An administrator of Claude Desktop on third-party (3P) may want each new chat, task, and Code session to open the same way, whatever the user selected previously. In that arrangement, a switch to a different model, or a changed effort level on the default model, lasts for that one conversation or session. The next one opens on the default model (the first `inferenceModels` entry when a list is set) at its starting effort level. Setting `alwaysStartWithDefaultModel` to `true` turns this on.